**Should I send the partial text back when resuming?**

*My instinct is to paste the cut-off text into an assistant message so Claude knows where it was. Is that right for Resumable Messages?*

Leave the partial text out. With Resumable Messages (beta on the Claude API, header `resumption-2026-10-08`), the API replays incomplete blocks itself when you resume, and the resumption token stands for them.

To continue a paused turn, repeat the same request with two additions. Put the complete blocks from the paused response's `content` into an assistant message. Then pass the token, found in `stop_details.resumption`, in the request's `resumption` parameter. Items from `incomplete_content`, such as `incomplete_text`, stay on your side.